A hotel group's operations engineer is sorting credentials into two piles: those that only flip settings and those that can cause software to run. She has put the key that edits which add-ons Claude loads in the front-desk Slack channels into the first pile.

It belongs in the second. That key is an Enterprise Admin API key with the `write:claude_tag` scope for the Claude Tag API (beta, Claude Enterprise organizations only). With it, a caller can add a plugin to a Claude Tag Bundle, the object that gives Claude tools in the Slack channels and workspaces where it's attached. A plugin can contain hooks and MCP servers, and once the plugin is added, these run in every session that uses the Bundle. Whoever holds the key can therefore put code into Claude's Slack sessions. The engineer should treat it as security-sensitive and keep its holders few.